**Logging Compliance API failures: which fields are worth keeping?**

*I'm designing the log line for our Claude Compliance API client. I assumed this API has its own special error schema.*

It uses the standard Claude API error format. A failed call gives you three things: a status code outside the 2xx range, a `request-id` response header, and a JSON body whose `error` object holds `type` and `message`. For example:

```json
{
  "error": {
    "type": "invalid_request_error",
    "message": "Compliance API is not enabled for this organization"
  }
}
```

Log all of them, and remember that `request-id` comes from the response headers, so a logger that saves only the body can miss it. When you escalate a Compliance API error to support, include that `request-id` value.